Review instructions and Use as is are the two ways to accept the instructions of a project imported from Claude for Government Web into Claude Desktop. A project that had instructions displays a notice after the import, and Claude does not follow those instructions until they are accepted. Review instructions lets you edit the text and save it, while Use as is accepts it unchanged.